**Q: Our whole team gets "Claude isn't available for your organization here" in the Claude add-in for Office. We already manage Claude Desktop in the Enterprise Admin Console, so shouldn't the add-in work automatically?**

No, because sign-in from the Claude for Microsoft 365 add-in is off by default. The message means the member can't use add-in sign-in in the organization that they chose. As the admin, check three things:

1. The Connection page under Desktop 3P is saved.
2. "Allow sign-in from the Claude add-in" is on under Office Agents.
3. The member is still in the organization.

Members also see this message after an admin turns sign-in off and saves the change. When you've fixed the cause, have them select "Try again" or sign in again.